A farm cooperative's developer maintains two allowlists per platform for an irrigation planner: one for its Messages API chat and one for its Managed Agents jobs. He wonders whether the second list is needed to track where Claude's earlier reasoning is handled the same way.

For preserved thinking, the feature that decides which thinking blocks from earlier turns remain usable, one list per platform is enough. Wherever it is listed for Managed Agents, the models match those for the Messages API. The Claude API and Claude Models on Google Cloud (Anthropic managed) list nine for both: Claude Fable 5.2 and 5.1, Claude Mythos 5.2 and 5.1, Claude Opus 5.6 and 5.5, Claude Sonnet 5.6 and 5.5, and Claude Haiku 5.5. Claude Platform on AWS lists seven for both, the same set without the two Claude Mythos models. Other offerings list only the Messages API.